How a Python MCP server will be used determines the transport it should run on. A server offered as a web service, reached remotely, or shared by multiple clients calls for Streamable HTTP. A server that works as a command-line tool, a local integration, or through subprocess execution calls for stdio. This transport selection advice for FastMCP servers comes from the Python MCP server guide in Anthropic's mcp-builder skill.